# Worked example: syncing plugins from self-managed GitLab to claude.ai

A platform team keeps its plugin marketplace, the repository that lists its plugins, at `https://gitlab.example.com/platform/claude-plugins`. Priya is an Owner of the team's claude.ai organization and wants to distribute those plugins to members.

**Creating the token.** Marco, the engineer who maintains the repository, creates a fine-grained access token in GitLab with **Project: Read**, **Branch: Read**, and **Repository: Read**, at the Reporter role. Reporter is the lowest role that is accepted for syncing. Had he made a legacy token, the `read_api` scope with the same role would have done the job.

**Adding the configuration.** Sync from GitLab can't begin until the host has a GitLab configuration, which holds the access token. Priya adds one for `gitlab.example.com` at **Organization settings > Git providers**, a step for an Owner. GitLab configurations are in public beta, and they apply to plugin marketplace sync and nothing else.

**Adding the marketplace.** Priya's **Organization settings** shows **Plugins & skills**, so she selects **Add**, then **Sync from GitLab**. On a page named **Plugins**, the path would be **Add plugins**, then **Sync from GitLab**. She enters the project's HTTPS URL:

```
https://gitlab.example.com/platform/claude-plugins
```

**Seeing what triggers an update.** Priya turns on **Sync automatically**. Marco's token can't create webhooks, so automatic sync starts after the marketplace's webhook is added in GitLab. Later, Marco pushes a change to a feature branch and no sync starts. Sync reads the project's default branch, and only pushes to that branch start one.

The same sequence applies to a project hosted on gitlab.com.